**Our lead lists are a mess, and I heard Cox fixed theirs with Claude. What did they build, and how well did it work?**

Cox Communications built a lead validation pipeline in which Claude researches and verifies each sales lead, so messy lists become clean, usable records. The pipeline sits on The Cube, Cox's six-layer, AI-curated data architecture, and it targeted lead lists that had been unreliable and expensive to build.

In Anthropic's case study of June 29, 2026, Cox reported three results. Validating and enriching a lead cost 86% less, accuracy went from 18% to 97%, and each lead was processed in under a minute. The case study says this let sellers spend their time on prospects worth pursuing.